**Q: I've lost track of which model my Claude Code session is on. Where do I look?**

There are two places to check. Run `/status` in the session, and Claude Code shows the model you're currently using along with your account information. The status line also shows it, but only if you have a status line configured, so `/status` is the option to use when you haven't set one up. The check is useful because a session can run on a model other than the one you saved, for instance when an organization's admins set a default that overrides it or when Claude Code switches to a fallback model. To change models, run `/model`.